**The `anthropic-beta` header for advisor requests**

`anthropic-beta: advisor-tool-2026-03-01` is the header form of the opt-in for the Claude API advisor tool, a beta server-side tool through which the request's model consults an advisor model. Its Python SDK equivalent is the `betas` argument on the beta messages method:

```python
response = client.beta.messages.create(
    betas=["advisor-tool-2026-03-01"],
    tools=tools,        # includes the advisor tool
    messages=messages,
    **other_params,
)
```

When the conversation continues, the whole of `response.content` is appended to `messages`. That includes each `advisor_tool_result` block, which holds the result of a consultation.